**Q: Does the beta header matter if I use an SDK for the Claude Tag API? A coworker leaves it out of her SDK code and it works, but my hand-built request fails.**

It matters on every request; her SDK is sending it for her. The Claude Tag API, a beta for Claude Enterprise organizations, requires this header:

```
anthropic-beta: experimental-claude-tag-2026-10-21
```

When it's absent, the API answers `404` as if the endpoint didn't exist, which is easy to mistake for a wrong URL. The SDKs attach both `anthropic-beta` and `anthropic-version` automatically, and so does the `ant` CLI, where the commands live under `ant beta:organization:claude-tag`. A request that you assemble yourself gets no such help, so add the beta header there by hand.